Kofi manages the Slack channel for a data pipeline team. GitHub is already linked to the company's Claude organization, and he has been clicking through GitHub's settings looking for a way to let Claude work on the pipeline repository in his channel.

He is looking in the wrong product. Granting repositories to Claude Tag happens in Claude Tag admin settings, not GitHub's settings. It requires the **Owner** role or the **Claude Tag Admin** permission in the Claude organization.

Kofi has neither, but as a channel manager he can add repositories to his own channel. The limit is that he can add only repositories his GitHub account is an admin of. If he administers the pipeline repository on GitHub, he can add it himself. Otherwise an Owner or a Claude Tag admin has to grant it.